**Reading batch outcomes line by line in Rust**

Outcomes from the Claude Message Batches API reach a Rust program one line at a time. A `while let Some(line)` loop handles them in turn, reading `line.custom_id` to learn which request a line answers and `line.result` to see what happened to it. The loop advances with `try_next()`, and the stream it consumes comes from the Claude API Rust SDK method `batches.results`.

```rust
let mut results = client.messages().batches().results(&batch.id).await?;
while let Some(line) = results.try_next().await? {
    println!("got a result for {}", line.custom_id);
}
```